A localization studio wants Claude to emit an entire translated game script per request, which means far more output than usual. Its Go developer simply typed a bigger number into the output limit of the overnight bulk job and left everything else alone.

Reaching a `max_tokens` of up to 300,000 in the Message Batches API takes a beta. In the Claude Go SDK, the batch is created through `client.Beta.Messages.Batches`, names `output-300k-2026-03-24` in the `Betas` field of `BetaMessageBatchNewParams`, and uses a supported model. Claude Opus 5.6 and Claude Sonnet 5.6 are excluded.

```go
batch, err := client.Beta.Messages.Batches.New(ctx, anthropic.BetaMessageBatchNewParams{
    Betas: []anthropic.AnthropicBeta{"output-300k-2026-03-24"},
    Requests: []anthropic.BetaMessageBatchNewParamsRequest{{
        CustomID: "script-1",
        Params: anthropic.BetaMessageBatchNewParamsRequestParams{
            Model:     supportedModel, // not Claude Opus 5.6 or Claude Sonnet 5.6
            MaxTokens: 300000,
            Messages:  msgs, // []anthropic.BetaMessageParam
        },
    }},
})
if err != nil {
    log.Fatal(err)
}
fmt.Println(batch.ID)
```